**Q: I've always been told that one typo in our managed `sandbox` block makes Claude Code throw out the whole thing. Is that still true?**

That describes older releases. Claude Code v2.1.283 and later validate each field of the `sandbox` block in managed settings (the policy your organization deploys to developers' machines) on its own, so one invalid value doesn't cost you the rest of the block. The warning names the bad field and tells you what happens to it, which depends on what that field controls.

Versions before v2.1.283 behave close to what you remember. When a value outside `credentials` is invalid, they drop every `sandbox` field except `credentials`. Any machine still on such a version loses those fields over a single invalid value.